"The events can't show how the job was divided" is a mistaken claim about Claude Managed Agents (beta). When a translation run built from an agent-written dynamic workflow returns uneven output, the division of labor and every thread's opening instructions can be inspected with no paid turn. Diagnosis therefore starts there. The phase list is in the `workflow_run.created` event, each thread's own stream carries its first input as `agent.thread_message_received`, and agents that the workflow defined expose their prompt as `system` on the thread's `agent`.